Encrypted objects that Anthropic has stopped tracking can sit in an Amazon S3 bucket indefinitely when it serves as customer-owned storage in the Enterprise Frontier Safeguards (EFS) beta. They come from writes under `media/` that were interrupted or repeated. The setup files contain no lifecycle rule that deletes them. One process does look for them, though it may leave them where they are: the monthly cleanup of `media/`.